Crew scheduling at a landscaping firm runs through an assistant that seems forgetful: by its third step it has lost track of the jobs it already assigned. A helper function writes out the conversation by hand before every call and includes only the newest exchange.

With the Claude API, the history belongs in one running `messages` list. It starts with the user's request, and each turn is appended. Passing the same list every time gives each request the complete prior context. In Python:

```python
messages = [{"role": "user", "content": "Assign Tuesday's three mowing jobs to crews."}]

response = client.messages.create(
    model="claude-opus-5-6",
    max_tokens=1024,
    tools=tools,
    messages=messages,
)

# after running the requested tools:
messages.append({"role": "assistant", "content": response.content})
messages.append({"role": "user", "content": tool_results})
```

Here `tool_results` is the list of `tool_result` blocks that carry tool output. The next `client.messages.create` call again uses `messages=messages`, so nothing is rebuilt.